What tooltip text belongs on the "No project" bar? A developer building a spend chart for a chain of climbing gyms needs an accurate answer.

The chart uses a Usage and Cost Analytics API report grouped by both project and project tag (beta, header `analytics-usage-cost-2026-08-24`). In that report, rows with no project ID have no tag value either, and they hold six kinds of usage and cost:

1. Usage outside a project.
2. Usage from products that don't record a project.
3. Most usage from before reporting by project was available to the organization.
4. Some usage that had no project assigned when it occurred.
5. Some usage for projects that a person can't open.
6. Part of each claude.ai Research run's cost.

These rows are expected, so the bar should stay on the chart with this list as its explanation.